A studio owner using Elena's scheduling assistant complained that Claude offered "Weekly" and "Monthly" reminders when she wanted them every ten days. There was no way to say so, and she picked the nearest wrong choice.

Elena's app is built on the Claude Agent SDK, where Claude asks clarifying questions with the `AskUserQuestion` tool and supplies 2-4 predefined options. Those options won't always cover what a user wants. The app can display an additional "Other" choice after Claude's options that accepts text input.

The value sent back is the user's own text, not the word "Other". In the `answers` object that Elena's `canUseTool` callback returns, the entry looks like this:

```json
{
  "How often should reminders go out?": "Every ten days"
}
```

Elena returns it together with the original `questions` array, just as she would for a predefined label.